**If one of my desktop tools returns a string, does it replace the "Clicked." message? And how do `zoom` and `cursor_position` show up?**

The string is added, and the confirmation stays. In the beta computer toolset of the Claude Python and TypeScript SDKs, a tool such as `left_click` returns either nothing or one line of text. Claude reads a short confirmation like `Clicked.` first, followed by your line in a separate text block.

Three tools work differently. `zoom` and `screenshot` return a `BetaScreenshotResult`, which reaches Claude as one image block. `cursor_position` returns a `BetaComputerCursorPositionResult`, rendered as `X={x},Y={y}`, so a cursor reported at x 640 and y 360 reads `X=640,Y=360`. You return those types, and the SDK builds the `tool_result` from them.